At the bottom of his neighborhood association's annual report, Walt typed "AI contributed to this work." A board member wrote back asking whether that meant the budget figures, the wording, or just the layout.

Her question shows the weakness of that sentence: vague language like this tells the reader nothing useful. An AI diligence statement, which is a transparent acknowledgment of AI's role paired with the author's responsibility for the result, should name the specific tasks AI assisted with. Typical tasks to name are drafting, research synthesis, data analysis, editing, and formatting.

Walt can fix his line by listing what really happened: "I used Claude for drafting the events summary and for editing the president's letter. I prepared the budget tables myself." The board member can then see which parts of the report involved AI and which did not.